**Can one agent in Claude Managed Agents have a persona, Anthropic's built-in tools and a tool of my own, or must I pick a single tool type? (Python)**

All three fit on one agent. The persona is the system prompt, which you pass as `system` to `client.beta.agents.create`. The `tools` list accepts the built-in `agent_toolset_20260401` toolset and `custom` entries side by side:

```python
import anthropic

client = anthropic.Anthropic()

agent = client.beta.agents.create(
    name="Code Reviewer",
    model="claude-opus-5-6",
    system="You are a senior code reviewer.",
    tools=[
        {
            "type": "agent_toolset_20260401",
            "default_config": {"permission_policy": {"type": "auto"}},
            "configs": [
                {"name": "web_fetch", "enabled": False},
                {"name": "web_search", "enabled": False},
            ],
        },
        {
            "type": "custom",
            "name": "run_tests",
            "description": "Run the test suite",
            "input_schema": {
                "type": "object",
                "properties": {
                    "test_path": {"type": "string", "description": "Path to test file"}
                },
                "required": ["test_path"],
            },
            "permission_policy": {"type": "auto"},
        },
    ],
)
```

Agents are persistent, so make this call during setup rather than in the request path. Store `agent.id` and pass it to each later session.